Terms, a bucket, and workspaces are the three things a company handles a single time when it prepares to offer Enterprise Frontier Safeguards (EFS) to the customers it serves with Claude. Anyone planning that one-time work on Claude Platform will find it under the title "Set up your organization." The beta status of EFS applies to this setup.